Two outcomes have fixed labels in Model Context Protocol proposal SEP-2322 (Multi Round-Trip Requests, created 2026-02-03). A finished, successful request whose result holds the final content is labeled `"complete"`. An unfinished request, whose result is an `InputRequiredResult` that the server returns when it needs another round trip, is labeled `"input_required"`. Further labels can come from extensions, which is why the union also admits `string`. The MCP TypeScript schema gathers these under the name `ResultType`, written `"complete" | "input_required" | string`.